**Prefix check: two remedies for condensed history**

The prefix check, which Claude models with preserved thinking such as Claude Opus 5.6 apply to returned thinking blocks, affects code that trims, collapses, or summarizes older turns while keeping the latest turns unchanged. The kept turns' thinking was produced with the original older turns ahead of it. Two remedies exist, and either one works. You can let the API write the summary, or you can remove the thinking from the turns you keep.